**Finding the Linux option when the prompt box is centered**

Hana, a data engineer, opens Claude Code Desktop on Windows and wants Claude to work in her Ubuntu installation, where her pipeline code is stored. She starts a new session in the Code tab and sees the prompt box in the middle of the window, with no obvious mention of Linux.

What she wants is a WSL session, which runs Claude Code inside an installed WSL 2 distribution. With the prompt box centered, the path is:

1. Open the **Runs on** menu, the second control under the box.
2. Open the **Other machines** submenu.
3. Pick the distribution.

If **Runs on** is hidden, Hana opens the folder menu, which is the first control, and looks under **Environments > Other machines**. These steps apply only to the centered prompt box; with the box anywhere else, distributions are listed in the environment selector under **WSL**.